A platform engineer calls the Sessions API for Claude Managed Agents from two places: a service that uses the Anthropic SDK, and an old script that sends raw HTTP requests. The script's calls show up in traces with no link to anything else.

OpenTelemetry parenting explains it. An `anthropic.sessions.<method>` span is `CLIENT` when the SDK emits it and `SERVER` when the API does. The SDK span's parent is the span that is current in the application when it calls the method, or none if no span is current.

The API span has no children, and its parent is the span in the request's `traceparent` header. For SDK requests that is the SDK span. Without the header, the API span has no parent. To connect the script's calls, he sends a `traceparent` header that identifies the script's span.